**`Shift+Left`, `Ctrl+]` and Tab in Claude Code 2.1.348**

`Shift+Left` and `Ctrl+]` are keys that Claude Code 2.1.348 added to fullscreen mode. Pressing `Shift+Left` at an empty prompt shows a cursor from which text can be selected, and `Ctrl+]` opens the link under that cursor. The same release gave permission prompts in screen reader mode a note field, which the user reaches by selecting an option and then pressing Tab.